A team that already runs an observability platform and wants a Claude Managed Agents (beta) session's turns, model requests, and tool uses to appear there should set up OpenTelemetry tracing. If the goal is only to learn how much the agent's work consumed, the answer is in the session's `usage` totals, which the C# and Go SDKs call `Usage`. Someone who wants to look over the agent's actions without writing code can open the session viewer in the Claude Console, provided they are a Developer or an Admin.